A freelance web consultant has been hired to redesign a language school's site. To prepare, she wants to study a competing school: how its site is divided up, which of its pages are popular, and what technologies it uses.

The Similarweb plugin for Claude has four tools for site content and pages, shown on its Claude marketplace listing under these names:

```
get-website-content-subdomains-agg
get-website-content-technologies-agg
get-pages-leading-folders-agg
get-pages-popular-pages-agg
```

The two that begin with get-website-content- refer to subdomains and to technologies. The two that begin with get-pages- refer to leading folders and to popular pages. Subdomains and folders bear on her question about structure, and the other two match her questions about popular pages and technologies. Since the listing says any website can be researched through simple prompts, she would name the competing school's site when she asks.